**Thinking adds room, not knowledge**

Thinking, the Claude Platform feature that lets Claude reason ahead of its answer, changes how Claude handles a problem without enlarging what it knows. With thinking on, a supported model such as Claude Opus 5.6 still draws on three things: the developer's prompt, tool results, and its training. What the feature contributes is space to test approaches, check results and drop weak paths. It adds no facts to those three inputs.